**Q: In Windsor.ai for Local Business, how do the Google skill and the insights skill differ? They sound like they overlap.**

They share some ground, but the scope differs. In the Windsor.ai for Local Business plugin for Claude, `google-business-profile` is the skill for Google Business Profile itself. It covers location views, clicks, calls, direction requests, search keywords, reviews and ratings, local posts and photos. The `local-business-insights` skill is for reporting on local businesses and multi-location brands, and its reports include bookings and food orders per location. A question about a location's photos or local posts falls under the first skill, while food orders broken out by location are listed under the second.